Combining your own encryption key with zero data retention (ZDR) is possible in some setups and blocked in others. A single Claude Platform workspace can't hold both a customer-managed encryption key (CMEK) and legacy zero data retention (Legacy ZDR). That restriction does not carry over to the pairing of CMEK with Claude Code ZDR, which one organization can run side by side on Claude Enterprise.